**Q: I moved from a Mac to Linux and links in Claude Code's fullscreen mode don't open the way I'm used to. File paths do nothing at all.**

The modifier key differs by platform. In Claude Code's fullscreen rendering (research preview), you hold `Cmd` on macOS, or `Ctrl` on Linux and Windows, and click a URL or file path to open it. When Claude Code handles the click, a file path in tool output opens in your file manager with that file selected.

Linux and WSL have an extra requirement for file paths: you need a file manager that provides the `org.freedesktop.FileManager1` D-Bus interface. Without such a file manager, clicking a file path opens nothing, even with `Ctrl` held.